Whether a Claude request gets an address check depends on the route it takes. Traffic through Claude Platform on AWS, Claude in Amazon Bedrock, Claude in Microsoft Foundry, or Claude Models on Google Cloud is outside the check. Inside it are the Claude Console interface, particular Claude API and Claude Managed Agents endpoints, and the Compliance and Admin APIs when the key covers that single organization. These are the boundaries of a Claude Platform organization's IP allowlist, which is in beta.